accept-agent-payments is one of the skills in Circle Skills, a stablecoin development plugin in the Claude marketplace. Its description says to use it when a developer wants to monetize an API, endpoint, service, model, dataset, tool or agent-facing resource. The payment approaches it names include Circle USDC pay-per-call payments, Gateway Nanopayments, x402 and HTTP 402.